Diego is writing the screen that shows his logistics firm what Anthropic did about traffic it flagged. He wants to know which outcomes to draw icons for, and whether his list can be treated as final.

The Claude platform's beta Compliance API describes these outcomes with `BetaComplianceReviewCaseAction`: an action that Anthropic took on the flagged traffic or because of the review case. It currently takes one of three forms:

- `BetaComplianceReviewRefusalAction`
- `BetaComplianceReviewWarningLetterAction`
- `BetaComplianceReviewOrganizationBannedAction`

The list is not closed. Anthropic's API reference says that new types can appear, so a client should accept a type that it doesn't know. Diego draws three icons and adds a generic fallback, so that an unfamiliar action is displayed rather than crashing his screen.